# The frontmatter of an Agent Skill

Every Agent Skill has a file named SKILL.md, and that file contains a block of YAML metadata called frontmatter. The agent skills open standard defines the core fields, and Claude Code adds a few of its own, such as `model`. Two fields are required, `name` and `description`, and a basic skill works with only those. The rest, including `allowed-tools` and `model`, are optional.

This frontmatter uses both required fields and two optional ones:

```yaml
---
name: codebase-onboarding
description: Helps new developers understand the system works.
allowed-tools: Read, Grep, Glob, Bash
model: sonnet
---
```

**`name`** identifies the skill. It may contain lowercase letters, numbers and hyphens only, and it can be at most 64 characters long. It should also match the name of the directory that holds the skill, so the skill above belongs in a directory called `codebase-onboarding`. A value such as `Codebase_Onboarding` breaks the rule twice, once with capital letters and once with an underscore.

**`description`** tells Claude when to use the skill, in no more than 1,024 characters. Of all the fields it matters most, because Claude uses it to decide whether a request matches the skill.

**`allowed-tools`** pre-approves the tools it lists, so Claude can use them without asking permission for the rest of the turn that invoked the skill. It does not limit Claude to those tools. `Bash` listed alone, as it is here, pre-approves shell commands in general and belongs only in skills you trust.

**`model`** specifies which Claude model to use for the skill. It is a Claude Code addition rather than a core field of the standard, and the example sets it to `sonnet`.